# Fact-Check: Four Claims on a Draft Slide About Claude's Languages

A draft sales slide quoted Claude's zero-shot results on Global-MMLU, a multilingual version of the MMLU knowledge benchmark. Each claim is assessed below.

**Claim: "Claude Sonnet 5.6 gets 99.2% of Spanish questions right."**
Incorrect. The figure is relative: Sonnet 5.6's Spanish result equals 99.2% of Sonnet 5.6's English result. It is not an accuracy rate.

**Claim: "Fable 5.2 beats Opus 5.6, since it shows 98.5% in Yoruba against 97.2%."**
Unsupported. Both numbers are quoted accurately, but each is a share of that model's own English score. The table is meant for comparing languages inside a single model and must not be used to rank models.

**Claim: "Claude Opus 5.6 is better at Spanish (99.6%) than at French (99.2%)."**
Unsupported. A 0.4-point gap falls under the threshold of about 1 percentage point, below which differences are measurement noise.

**Claim: "Every listed language stays above 98% of English on these three models."**
Partly true. It holds for Claude Fable 5.2, which keeps 99.2% or more everywhere except Yoruba at 98.5%. It fails for Claude Opus 5.6, which keeps 99.0% or more with three exceptions (Bengali 98.8%, Swahili 98.4%, Yoruba 97.2%), the last of them below 98%. It also fails for Claude Sonnet 5.6: most of its non-English languages lie between Bengali's 98.0% and Spanish's 99.2%, while Swahili is at 97.7% and Yoruba at 95.0%.

**Replacement wording for the slide:** "On zero-shot Global-MMLU, Claude Fable 5.2 retains at least 98.5% of its own English score in all 14 listed non-English languages, Claude Opus 5.6 at least 97.2%, and Claude Sonnet 5.6 at least 95.0%. These are within-model figures and do not rank the models."